Catching a missing terminal description at build time takes one Dockerfile line in a self-hosted Claude Managed Agents sandbox image. The worker's `bash` reads `d/dumb` from the directory in `TERMINFO`, and that directory varies. It's `/etc/terminfo` on Alpine with `bash` installed, and `/lib/terminfo` or `/usr/share/terminfo` on bases like Ubuntu or Debian, depending on which one contains the file. Write the same directory in the setting and in the check. If it's `/usr/share/terminfo`, then `RUN test -r /etc/terminfo/d/dumb` becomes:

```dockerfile
ENV INPUTRC=/etc/inputrc TERMINFO=/usr/share/terminfo HISTFILE=/dev/null
RUN test -r /usr/share/terminfo/d/dumb
```